Contradictions, drifted specifics and gaps worth naming are the problems that Claude is instructed to look for once a law student's setup interview ends. The instruction is to re-read the captured answers before the profile is written. A confirmation follows the writing, when the user is asked, "Here's what I captured — anything wrong?" Both steps come from the `cold-start-interview` skill of the law-student plugin in Anthropic's claude-for-legal repository.